**`cmek_key_disabled`: order of checks**

`cmek_key_disabled` has a narrower name than its set of causes. This 400 error on Claude Platform means the key management service holding your customer-managed encryption key (CMEK) refused Anthropic's call. Work through the list in sequence:

1. The key is disabled.
2. Anthropic's access to the key was removed (your provider's setup page shows the access needed).
3. AWS KMS only: the key policy lists workspaces but not this one.
4. AWS KMS only: an IP condition blocks Anthropic's outbound IP addresses.

Be aware that two limits apply when access returns.